An office assistant has drafted a message to a supplier, but it reads stiffly and she wants it smoother before sending. This is the kind of need that WRTN's productivity features serve. WRTN is a consumer AI aggregator in South Korea and Japan, and productivity is one of its three domains, beside companionship and entertainment.

In that domain, Claude helps WRTN's users improve their written communication with more natural, polished language. "We use Claude for rewriting," said Djay Lee, WRTN's CPO and co-founder, in Anthropic's case study. Lee also gave the reason it works: he noted that Claude's ability to understand and maintain context makes it effective for the job.